**In most agent frameworks I've used, the loop and the tools share one process in a sandbox. Does the Claude Managed Agents loop run inside the container too?**

It doesn't. Managed Agents separates the two. The agent loop, meaning Claude plus the tool calls it makes, runs on Anthropic's orchestration layer. The Container is an isolated compute instance that serves as the workspace where tools execute: bash commands, file operations and code.

The link between them is the tool call. When the agent needs to run a shell command or work on a file, the loop on the orchestration layer issues a tool call, and that call acts on the container. The container is provisioned from an Environment template (`/v1/environments`) and has no API endpoint of its own.